**Scope of the `otlpContentCapture` device policy**

The `otlpContentCapture` device policy, which controls content capture in Claude Cowork's OpenTelemetry events on Team and Enterprise plans, applies to Cowork sessions started from Claude Desktop. It holds whether such a session runs on the user's computer or in the cloud. It does not apply to scheduled tasks that run in the cloud or, where chat and Cowork are unified, to chats that Claude moves into the cloud. Sessions started on the web or in the mobile app are also unaffected. All of those carry metadata only.